`body=` on `client.get`, `client.post`, `client.put`, `client.patch` and `client.delete` is always JSON-serialised in the `anthropic` Python SDK 1.x. Passing raw `bytes` there, as 0.x code could, now breaks. Raw payloads go through `content=`, and so do iterators used for streaming uploads. The example also changes `cast_to` from `httpx` to `httpx2`, the fork that 1.x uses for HTTP.

```python
# 0.x
client.post("/v1/example", body=b"raw payload", cast_to=httpx.Response)

# 1.x
client.post("/v1/example", content=b"raw payload", cast_to=httpx2.Response)
```